# Briefing: The Shared Parts of the mcp-builder Example Server

**Subject.** The Python MCP Server Implementation Guide, stored at `skills/mcp-builder/reference/python_mcp_server.md` in Anthropic's anthropics/skills repository, provides a full Model Context Protocol (MCP) server written with FastMCP, the high-level framework of the MCP Python SDK. The "Example" service and the URL `https://api.example.com/v1` are placeholders.

**Dependencies.** `FastMCP` comes from `mcp.server.fastmcp`. Pydantic supplies `BaseModel`, `Field`, `field_validator` and `ConfigDict`. The file also imports `Enum` from `enum`, `Optional, List, Dict, Any` from `typing`, and `httpx`, which handles HTTP requests.

**Layout.** After the imports comes `mcp = FastMCP("example_mcp")`. Constants such as `API_BASE_URL` follow, then enums, then the Pydantic input models. Shared utility functions come next, ahead of the tool definitions. The last lines start the server:

```python
if __name__ == "__main__":
    mcp.run()
```

**One path to the API.** API calls go through a single helper among the shared utilities. It defaults to `GET`, joins the endpoint to the base URL, sets `timeout=30.0`, checks the status and returns the parsed JSON.

```python
async def _make_api_request(endpoint: str, method: str = "GET", **kwargs) -> dict:
    '''Reusable function for all API calls.'''
    async with httpx.AsyncClient() as client:
        response = await client.request(
            method,
            f"{API_BASE_URL}/{endpoint}",
            timeout=30.0,
            **kwargs
        )
        response.raise_for_status()
        return response.json()
```

**Reaching the server from a tool.** The guide's discussion of advanced features describes `Context`, an object that FastMCP can inject into a tool as `ctx`. Through it, the guide says, a tool can access server configuration with `ctx.fastmcp.name`, which holds the server name, and can read MCP resources with `ctx.read_resource(uri)`.